Samuel teaches a weekend coding workshop. For the exercise repository, he wants Claude Code to accept one locally launched tool, a filesystem server started with `npx`, identified by how it is launched and not by whatever a student calls it.

Claude Code's `allowedMcpServers` setting handles this with a `serverCommand` entry. The setting allowlists the MCP servers users can add, and this `settings.json` allows only the stdio server that the listed command starts:

```json
{
  "allowedMcpServers": [
    { "serverCommand": ["npx", "-y", "@modelcontextprotocol/server-filesystem"] }
  ]
}
```

The array holds the command and its arguments, and Claude Code matches them exactly. A server launched with different arguments does not match this entry. Allowlist entries from every settings file merge, so a student could still approve another server in personal settings unless `allowManagedMcpServersOnly` is set in managed settings.